# Listing Workspaces with the Anthropic Terraform provider

The Anthropic Terraform provider manages an Anthropic organization and its Claude Managed Agents resources as code. It is public beta software, so later releases may bring breaking changes, and it is installed from the source address `anthropics/anthropic`. One of its data sources, `anthropic_beta_workspaces`, lists Workspaces and returns them in a read-only attribute list named `items`.

None of the data source's arguments is required. The six optional ones are `betas`, `ids`, `include_archived`, `include_default`, `max_items` and `user_profile_ids`.

Three of them shape the scope and size of the result. The Boolean `include_archived` decides whether Workspaces that have been archived are part of the response. The Boolean `include_default` does the same for the organization's default Workspace. The number `max_items` sets a ceiling on how many items are fetched, and leaving it unset or setting it to 0 fetches everything.

```hcl
data "anthropic_beta_workspaces" "all" {
  include_archived = true
  include_default  = true
  max_items        = 0
}
```

The `betas` argument affects the request header. It holds a list of strings that go into the `anthropic-beta` header on top of whatever the provider's own `betas` already supplies.

Every element of `items` describes one Workspace through read-only attributes. `id` and `name` identify it. `created_at` and `archived_at` are RFC 3339 datetime strings, and `archived_at` is `null` for a Workspace that is not archived. `display_color` is the hex color code that represents the Workspace in the Anthropic Console. The remaining attributes are `tags`, `compartment_id`, `external_key_id`, `user_profile_id`, `data_residency` and `inference_data_privacy`, which cover user-defined labels, encryption, the attached user profile, data location and the handling of retained inference data.